`managed-config.txt` is the file in a Claude Desktop diagnostic report that shows where the app read its configuration from and each key's configured or default value. Anything the app could not parse is listed under `Parse errors`, and secret values are redacted. To produce the report while verifying a Claude for Government deployment, open **Help**, choose **Troubleshooting**, then **Generate Diagnostic Report**, and click **Export to file**, which saves a `.zip`. If that archive has no `managed-config.txt`, no configuration reached the app.